**Why some sessions still run the old model**

After an agent's model is updated, certain workloads go on using the previous model. In the Claude Managed Agents beta, the cause can be a reference to the old agent version, held by a version pin, a scheduled deployment or another agent's list. The work cascades: suppose agent A lists agent B. Updating B means updating A so that its list references B's new version, which gives A a new version of its own. Pins, deployments and lists that refer to A then need moving too.